`data_analyst_agent.ipynb` is an applied cookbook for Claude Managed Agents, Anthropic's hosted runtime for stateful, tool-using agents. It builds an analyst agent that takes a CSV and turns it into a narrative HTML report using pandas and plotly. Along the way, the reader configures an environment and an agent, mounts a dataset, streams the run and retrieves the artifacts that the agent generates.